An assistant that must discuss developments from early 2026 from the model's own knowledge needs a cutoff past that period. Claude Fable 5.2 and Claude Haiku 5.5 have a reliable knowledge cutoff of June 2026, and Claude Opus 5.6 and Claude Sonnet 5.6 reach October 2026. That cutoff marks the date through which knowledge is most extensive and reliable. Claude Opus 4.6 falls short, with reliable knowledge through May 2025 and training data ending in August 2025.